**Q: Big picture, where does Tines think it fits as companies adopt AI, and how much does Anthropic matter to that?**

Stephen O'Brien, who leads the Product team at the workflow automation company Tines, said in Anthropic's case study: "We see Tines as being a core solution that enables businesses to harness the full power of AI." He stated the goal as maximizing enterprise AI adoption and driving "unparalleled return on customers' investments in AI." The case study adds that Tines envisions its automation platform as the backbone of enterprise AI operations. On Anthropic, O'Brien said: "Our work with Anthropic is essential in this regard and we can't wait to see where it goes next."